**How Claude Decides to Use a Skill**

A skill is a set of custom instructions, written in a SKILL.md file, that extends Claude's capabilities for a specific task or domain. Triggering is the moment when Claude calls on a skill. Anthropic's guide "How to create Skills," dated November 19, 2025, explains that Claude makes this choice by evaluating skill descriptions against the user's request and judging their relevance. The guide states that this is not keyword matching, because Claude understands semantic relationships. Wording still matters, since a vague description reduces triggering accuracy.

The guide names two ways a description goes wrong. One that is overly generic causes inappropriate activation, so the skill fires when it should not. One that is missing use cases causes missed activations, so the skill stays unused when it was needed. Triggering is also not limited to one skill per request: multiple skills can activate simultaneously if they address different aspects of a complex task.

The docx skill, which the guide presents as a real-world example, shows a detailed description in practice. Its frontmatter, the block of fields at the top of SKILL.md, has three fields:

```
name: docx
description: "Comprehensive document creation, editing, and analysis with support for tracked changes, comments, formatting preservation, and text extraction. When Claude needs to work with professional documents (.docx files) for: (1) Creating new documents, (2) Modifying or editing content, (3) Working with tracked changes, (4) Adding comments, or any other document tasks"
license: Proprietary. LICENSE.txt has complete terms
```

The first sentence of the description states capabilities. The second lists the situations involving .docx files in which the skill applies, and it ends with the open category "any other document tasks."